# Timeline of a Zoom User OAuth connection

This sequence traces Zoom's Authorization Code flow as laid out in the authentication-flows guide of the partner-built Zoom plugin, which lives in Anthropic's knowledge-work-plugins repository on GitHub.

**The click.** A user presses "Connect to Zoom" in the app.

**The redirect out.** The user is sent to `https://zoom.us/oauth/authorize?response_type=code&client_id=XXX&redirect_uri=YYY&state=ZZZ`.

**The decision.** The user grants permission. The error `access_denied` means that the user refused, and the guide says to handle that gracefully in the UI.

**The redirect back.** Zoom returns the user to the app's callback with `code` and `state` parameters, as in `https://yourapp.com/callback?code=AUTH_CODE&state=ZZZ`.

**The exchange.** To turn the code into tokens, the app POSTs to `https://zoom.us/oauth/token`. The request has an `Authorization: Basic` header holding base64-encoded `CLIENT_ID:CLIENT_SECRET`, uses `Content-Type: application/x-www-form-urlencoded`, and sends the body `grant_type=authorization_code&code=AUTH_CODE&redirect_uri=https://yourapp.com/callback`, with the app's own callback URL as the last value.

**Storage.** The guide recommends encrypting tokens at rest. For web apps it recommends httpOnly secure cookies, with example settings of `httpOnly: true, secure: true, sameSite: 'strict', maxAge: 3600000`. It warns that localStorage is an insecure place for tokens and that logging them leaks credentials.

**Use and renewal.** The app makes API calls with the `access_token` and refreshes it once it expires.

Two other Zoom OAuth errors point to the app's own setup. A wrong client ID or secret causes `invalid_client`, which calls for verifying the credentials. A scope, meaning a requested permission, that is not approved for the app causes `invalid_scope`, and the fix is to check the app's scopes in Marketplace.